**Q: In the Code tab of the Claude Desktop app I got "Opus is experiencing high load. Switch to Sonnet." How do I switch? My terminal version mentions a slash command.**

Use the app's model picker. Claude Code prompts you to change models when one model is under particularly high load, and the wording depends on where the session runs.

In a session that the Claude Desktop app runs, such as the Code tab or Cowork, you see the message you quoted and switch with the picker. Otherwise the prompt points to the `/model` command, for example:

```text
Opus is experiencing high load, please use /model to switch to Sonnet
```

On Fable models the message names Fable. Switching helps because capacity is tracked per model.